**Fastest path to a running Claude Managed Agents session in Java? Ideally one API call.**

One call won't do it, because a session has to point at an agent that already exists. An agent is the persistent object that carries the model, system prompt and tools, so the Java flow opens with `client.beta().agents().create()` and only then reaches `client.beta().sessions().create`. Both live under the SDK's beta namespace.

When you build the session, you have two ways to name the agent. Pass the plain ID with `.agent(agent.id())`, or hand over the typed form made with `BetaManagedAgentsAgentParams.builder()...build()`. The agent step happens once, during setup. Store the returned ID, and later sessions need no further agent creation.